Summarizing this morning's headlines, or reading one particular documentation page by its address, goes beyond what Claude learned before its training cutoff or was handed in the prompt. The Claude API solves both cases on Anthropic's side: Claude issues a search query or names a URL, Anthropic runs it, and cited results return to Claude. News, current events, recent docs and specific URLs all fall under the server-side web search / fetch tool.